**No cleanup step before a comparison**

A buyer collecting proposals from several vendors might expect to sort and tidy them before any analysis can begin. That preparation is unnecessary when the comparison is done in a Claude chat. The documents can go in just as the vendors sent them, because Claude handles many formats and kinds of data and does the work of turning the contents into a structured comparison.